An internal harness that automatically resolves Linear issues is one example of a clear automatable interface. Interfaces of that kind are put forward as a way to minimize cross-functional approval gates. Both the approach and the Linear example appear among the learning topics for Will Larson's on-demand webinar on claude.com, "How to Roadmap with Decisions Rather Than Dates."